# Pre-merge checklist: a test for thinking that outlives compaction

Use this list before merging a test that checks whether thinking blocks in turns kept after Claude API compaction (beta) stay valid. "Kept turns" are those placed after the compaction block. Models with preserved thinking verify returned thinking against its conversation, a step called the prefix check.

**Headers**
- [ ] Requests send `compact-2026-09-04` for compaction and `thinking-binding-controls-2026-08-01`, which `thinking.block_binding.prefix_mismatch_behavior` requires. In the Python SDK: `betas=["compact-2026-09-04", "thinking-binding-controls-2026-08-01"]` on `client.beta.messages.create`.

**Model**
- [ ] All steps run on one model that performs the prefix check, for example Claude Fable 5.1 (`claude-fable-5-1`), the first model to check sent-back thinking. A model unable to read a thinking block discards it silently, and the test would show no error.

**Sequence**
- [ ] Step 1 holds a brief conversation with thinking enabled.
- [ ] Step 2 compacts the older turns and leaves out at least one turn containing a thinking block.
- [ ] Step 3 sends the compaction block, the kept turn and a fresh `user` message, in that order, with `prefix_mismatch_behavior` set to `"error"`.
- [ ] Step 4 examines what comes back.

**Assertion**
- [ ] The assertion targets the step 3 request. The compaction response itself reveals nothing about the kept thinking; the first request after the swap is where the answer appears.
- [ ] Pass means HTTP 200 with an empty `input_transformations` array: no thinking block failed the check or was dropped.
- [ ] Fail means a 400 stating that the block is bound to a different conversation. The test prints the message, since it begins with the path of the first block that failed.